An on-call assistant for a video streaming service sees timeouts that resemble last month's memory leak. Restarting the server fixed it then. The engineer wiring Claude Fable 5.1 into this role wants it to act alone at night without jumping to a familiar remedy.

Anthropic's autonomy block, the system prompt text that has the model proceed without waiting for permission, closes with a safeguard for exactly these commands:

```text
Before running a command that changes system state (such as restarts, deletes, or config edits), check that the evidence actually supports that specific action. A signal that pattern-matches to a known failure may have a different cause.
```

The instruction asks Claude Fable 5.1 to tie the evidence to the particular action it is about to take. Timeouts that look like a leak could come from something else, so the model is told to confirm that a restart is supported before it runs one.